**`compact_20260112` versus the `compaction` parameter**

`compact_20260112` is the edit for compaction at a token threshold on the Claude Messages API, and it's supported in conversations with async tools (slow calls answered with `status: "running"` and completed later). It is not the `compaction` parameter, which requests compaction on demand and returns a 400 error when running or late results are present. The edit yields a `compaction` block. If that block's `content` is `null`, no summary was generated, the API ignores the block, and nothing has been compacted, so retain the original messages.